**Q: Where do the memory commands live in the `ant` CLI? I keep guessing at names.**

Three command groups cover memory stores, the persistent stores that Claude Managed Agents read and write across sessions. The group `beta:memory-stores` handles store CRUD: create, retrieve, update, list, delete and archive. The group `beta:memory-stores:memories` works with individual memory entries, and `beta:memory-stores:memory-versions` covers edit history. Anthropic's "Agents that remember" workshop, which uses the preview `ant` CLI, points to `--help` on each group as the way to see everything that the CLI can do with memory stores:

```bash
ant beta:memory-stores --help
ant beta:memory-stores:memories --help
ant beta:memory-stores:memory-versions --help
```